Hannah's parser loops over the reply as if it were a plain list and never finds a plugin collection. She builds internal dashboards for a retail chain on Claude Enterprise.

The reply from the Claude API's List Plugin Marketplaces endpoint (`GET /v1/organizations/plugin_marketplaces`) is not a bare array. A successful call returns HTTP 200 with a JSON object holding two top-level fields. `data` is the array of plugin marketplace objects, and `next_page` is a pagination token or null. With the marketplace trimmed to three fields, it looks like this:

```json
{
  "data": [
    {
      "id": "marketplace_01HxQ3v9KpZ2mTn8RwLc4Ys7",
      "name": "engineering-tools",
      "type": "plugin_marketplace"
    }
  ],
  "next_page": "page_MjAyNi0wOS0xNlQxNDowNTowOVo"
}
```

Hannah should iterate over `data` and read `next_page` separately, allowing for null. The Plugins API is restricted to Claude Enterprise organizations and is not offered to Claude Platform (Claude Console) organizations or to those with HIPAA readiness enabled.